A screenwriting assistant built on Claude occasionally gets a reply in which the model declines the request. The app currently shows the writer a dead-end message, and the developer wants a second attempt to happen elsewhere.

On the Claude Messages API, a declined request comes back with `stop_reason` set to `refusal`. This is a stop reason on a successful response, so it differs from a 4xx or 5xx HTTP error and has to be detected in the response body. The handling is to read the response's `stop_details` field and retry on a fallback model, meaning another model that receives the refused request.

Claude Platform allows that retry in two places: server-side, or in the developer's own client code. Requests that enable Resumable Messages (beta), which let one turn span several requests, follow that feature's own steps for `refusal`.